**The `next_page` field in a Bedrock thread events response**

`next_page` is an optional string in the response of List Session Thread Events, the beta Claude Managed Agents endpoint on Amazon Bedrock. It is an opaque cursor for the next page of events, and it matches this pattern:

```
^page_[A-Za-z0-9_-]+$
```

The value starts with `page_` and continues with letters, digits, underscores or hyphens. The field is omitted when there are no more results.